Late on a Thursday, the owner of a two-person translation agency wants to see which of her Zoho Books invoices are overdue, who has already been nudged, and how much each client owes in total.

For Zoho Books, the invoice-chase skill in Anthropic's Small Business plugin uses two calls. The first is `list_invoices` with `status=overdue`, sorted by `due_date`. Each row carries `due_days`, `balance`, `customer_name`, `email`, `reminders_sent`, `last_reminder_sent_date` and the hosted `invoice_url`, which goes into the reminder. The second is `list_contacts` with `filter_by=Invoice.OverDue`, which gives the per-customer total.

Zoho Books has no send-reminder tool. The agency's reminders therefore route to the mail connector or come back as copy, the same handling the skill gives MYOB.